**Grepping `cma-server check-gateway` output for `check-gateway:` to detect success. Good enough?**

No, because both outcomes print that prefix. The command, which tests an MCP gateway with valid and invalid agent tokens for self-hosted Claude Managed Agents, first prints one line for each request that it sends, with the gateway's answer. A passing run follows with a line that starts with `check-gateway: PASS` and exits with code `0`. A failing run says what went wrong on a line that also starts with `check-gateway:`, and exits with code `1`.

Match the full `check-gateway: PASS` prefix, or test the exit code. After a failure, read the `check-gateway:` line for the reason.